A junior developer at a recruiting agency inherits a script that schedules interview calls. It has stopped working, and he has no idea which part to suspect first.

The REST API preflight runbook in the partner-built Zoom plugin, part of Anthropic's knowledge-work-plugins repository on GitHub, gives him a fixed order of checks to run before deep debugging:

1. Auth flow and endpoint.
2. Scope and account context.
3. ID semantics, meaning Meeting ID versus Meeting UUID.
4. Pagination and rate limits.
5. Webhook-driven workflows.
6. Quick probes, such as `GET /v2/users/me`.

Two more parts follow the checks. A fast decision tree maps 401, 404-like and 429 symptoms to likely causes, and a list of common integration mixups closes the runbook. He starts at step one and works down.